A seed catalog publisher has a saved cURL command that asks Claude to tidy up planting instructions through the Messages API. The company is consolidating on Google Cloud, and the developer expects to rebuild the request from scratch.

Little has to change, because a request to Claude Models on Google Cloud (Google managed) is nearly identical to a Messages API request. There are two main edits. First, `model` comes out of the body, since the Agent Platform endpoint URL (ending in `:rawPredict`) names the model. Second, the version moves out of the header and into the body as `anthropic_version`. The resulting body looks like this:

```json
{
  "anthropic_version": "vertex-2023-10-16",
  "max_tokens": 1024,
  "messages": [{"role": "user", "content": "Tidy up these planting notes."}]
}
```

The developer gets a token for the call from `gcloud auth print-access-token`, after running `gcloud auth login` or `gcloud init`.